An administrator who wants to see how much each of the organization's Claude chat projects was used on a particular day needs per-project activity metrics. The Claude API delivers them as a list ordered by project ID, fetched page by page with a cursor. The call that does this is named Get Chat Project Usage, and it is open to Claude Enterprise organizations whose API key carries `read:analytics`.

```
GET /v1/organizations/analytics/apps/chat/projects?date=2026-03-02
```